A solar installer's quoting tool has a Python deploy step that flips traffic to a new Claude workspace once its bucket reports `active`. The attach call in that step is right, but the trigger is too early. With Enterprise Frontier Safeguards (EFS, in beta), the Python SDK attaches an activated Google Cloud Storage bucket like this:

```python
client = anthropic.Anthropic()

workspace = client.beta.organization.workspaces.update(
    "wrkspc_01AbCdEfGhJkLmNpQrStUvWx",
    inference_data_privacy={
        "safeguards_storage": {
            "type": "external",
            "external_storage_id": "estrg_01SDCCSbTxrXDpWc1phhtcfK",
        },
        "human_review": {"type": "disabled"},
    },
    betas=["efs-2026-10-01"],
)
```

When it succeeds, the External Storage (Anthropic's record of the bucket) changes to status `active`. That status doesn't prove that data is landing there, because an attach doesn't take effect right away. The deploy step should send only test requests with no sensitive data until new objects arrive, then wait 10 more minutes. If another workspace already writes to the bucket, new objects prove nothing, so ask your Anthropic account team.